**`message.model` and `usage.iterations` in a server-side fallback response**

`message.model` names the model that eventually answered, such as `claude-opus-4-8`, when the Claude Messages API's beta server-side fallback (Claude API and Claude Platform on AWS) retries a classifier-blocked Claude Fable 5 turn. `usage.iterations` holds one entry per attempt:

```json
"iterations": [
  { "type": "message", "model": "claude-fable-5", "input_tokens": 408, "output_tokens": 0,
    "cache_read_input_tokens": 0, "cache_creation_input_tokens": 0 },
  { "type": "fallback_message", "model": "claude-opus-4-8", "input_tokens": 412, "output_tokens": 264,
    "cache_read_input_tokens": 0, "cache_creation_input_tokens": 0 }
]
```

The Fable 5 attempt has type `"message"` and the fallback attempt has type `"fallback_message"`. Every entry records the model plus input, output, cache-read and cache-creation token counts.